Eight built-in tools map to eight field names when Go code fills the `configs` array of a Claude Managed Agents agent toolset. The shell tool uses `OfBash`; the file tools use `OfRead`, `OfWrite` and `OfEdit`; pattern matching and text search use `OfGlob` and `OfGrep`; the web tools use `OfWebFetch` and `OfWebSearch`. These fields are the arms of the union `BetaManagedAgentsAgentToolConfigParamsUnion`. A `web_fetch` entry, with its settings elided as `...`:

```go
BetaManagedAgentsAgentToolConfigParamsUnion{OfWebFetch: &anthropic.BetaManagedAgentsWebFetchToolConfigParams{...}}
```